**Raising `maxTokens` for batches in Java**

*On Claude Opus 5.5 I add a beta header and set a huge `maxTokens` for batch requests. How do I enable the same thing for Claude Opus 5.6?*

You can't, because Claude Opus 5.6 has no extended batch output. The `output-300k-2026-03-24` beta header lifts the output limit for batch requests on Claude Opus 5.5, and it does nothing on Claude Opus 5.6.

With the header inert, the standard limit applies, and a request above it returns an error. Lower the value so that batch output fits within the standard limit. The parameter is `max_tokens` in the API, `maxTokens` in Java and PHP, and `MaxTokens` in C# and Go.